**Q: What happens if Claude can't fetch our connector permissions for a moment? Could a blocked tool slip through?**

It can't. On Claude Enterprise plans, when connector permissions (the per-role settings that mark connectors and tools as "Always allow," "Always ask," or "Blocked") briefly fail to load, access fails toward denying and never toward granting. No blocked tool ever reaches the connected service, whether that is Slack, Google Drive, Jira, or another connector your organization added. The member sees a banner reporting that connectors couldn't load, along with a retry option they can use to try again.